Priya teaches a bootcamp module on AI assistants. Her students keep asking how a model chooses between two lookups, and she wants a demo that needs no weather or news accounts.

The Claude Cookbook notebook "Extended thinking with tool use" has a multiple-tool-calls example in Python that fits. It gives Claude Sonnet 5.5 (`claude-sonnet-5-5`) two mock tools, `weather` and `news`, in a single `tools` list, and both return hard-coded data. The prompt describes an outdoor tech meetup in London and asks Claude to work out which tools it needs and in what order.

The request sets `thinking={"type": "adaptive", "display": "summarized"}`, so the response includes a summary of the reasoning, which the code prints. In the recorded run, the thinking block of Claude Sonnet 5.5 read: "London weather and outdoor tech news are unrelated requests, so I can fetch both at once."